# Troubleshooting MCP elicitation

These entries apply to elicitation in the Model Context Protocol (MCP), version `2026-07-28`. Elicitation lets a server ask the user for input mid-request, using form mode (the client builds a form from a schema) or URL mode (the user opens a URL supplied by the server).

## The server returns `MissingRequiredClientCapabilityError`

A server sends this error when it needs an elicitation mode that the client did not declare. Inspect the capabilities in the request's `_meta`:

```json
{
  "io.modelcontextprotocol/clientCapabilities": {
    "elicitation": {}
  }
}
```

The empty object declares form mode only, so a server that needs URL mode is right to return the error, since servers must not use an undeclared mode. A client that supports both modes declares `{ "form": {}, "url": {} }` as its `elicitation` capability, and it does so on each request.

## The server deleted a record although the user never agreed

The fault lies in the server's handling of the retried request. Three outcomes must all stop the action: the user declined (`decline`), the user dismissed the request (`cancel`), or the user answered no. Check the third path in particular. A server that proceeds whenever the action is `accept` will miss a submitted form in which the confirmation field is `false`.

## The client has no data after a URL mode request

This is the intended behavior. A client in URL mode finds out whether the user consented to open the URL and nothing else. The exchange itself, such as credential entry or third-party OAuth authorization, takes place between the user and the target site.